`authorization_endpoint` is the only URL in split-endpoint discovery metadata that names your allowlisted host. An authorization server returns this metadata at `/.well-known/oauth-authorization-server` when backend OAuth calls go over an MCP tunnel (research preview on Claude Platform). The issuer, token and registration URLs all use the tunnel hostname, and `S256` is the listed code challenge method:

```json
{
  "issuer": "https://auth.<tunnel-domain>",
  "authorization_endpoint": "https://<your-allowlisted-host>/authorize",
  "token_endpoint": "https://auth.<tunnel-domain>/token",
  "registration_endpoint": "https://auth.<tunnel-domain>/register",
  "code_challenge_methods_supported": ["S256"]
}
```